Before adapting an example to her company's engineering manuals, a technical writer wants to read exactly what the agents are told to do. Her colleague, a programmer, wants to see the helper code that the notebook calls. Both are looking at the knowledge-wiki quickstart in Anthropic's `claude-quickstarts` repository, which uses Claude Managed Agents to read a corpus once into a markdown wiki and answer from it.

The writer should open the `prompts/` directory under `managed-agents/knowledge-wiki`. It holds three kinds of prompt: the consolidation agents' prompts, the lead agent's prompt and the baseline analyst's prompt. The programmer should open `utilities.py` in the same quickstart directory, which holds the functions used by the notebook `distill_documents_into_knowledge_wiki.ipynb`. That notebook is the piece that gets run.